An administrator who catalogs his company's software is asked to record everything a requested Claude add-on exposes. The request is for Within, a plugin in the Claude marketplace that connects to a Within workspace so users can query their organization's processes. He has noted the tools named for processes and artifacts and needs the remainder and the total.

Within lists 21 tools. Nine are process tools, such as `get_process_details`, and four are artifact tools, such as `search_artifacts`. The remaining eight are:

```
search
fetch
list_accessible_workspaces
list_sessions
list_users
get_capture_stats
get_agent_builder_instructions
get_agent_builder_resource
```

Among these eight, three begin with `list_`, two carry `agent_builder` in their names, and `search`, `fetch` and `get_capture_stats` complete the group. Nine, four and eight add up to the 21 that the administrator enters in his catalog.